**Complete end conditions in Claude Tag**

The end condition of a Claude Tag task (a task given to Claude in Slack) should spell out everything it includes. "Babysit this PR until it merges" shows the risk: it can produce a merge the moment approvals arrive, before open review comments are addressed. If what the requester really means is that approvals are present, comments are resolved and the requester has given a final go-ahead, all three of those requirements belong in the text of the task.